A technical writer spends long afternoons in Claude Code revising a manual. The terminal flickers as output streams in, and she finds it tiring enough that she looks away until each response has finished.

An opt-in rendering mode addresses this. Claude Code 2.1.89, released April 1, 2026, added the environment variable `CLAUDE_CODE_NO_FLICKER=1`, which switches on flicker-free rendering on the terminal's alternate screen, together with virtualized scrollback. In a shell that accepts a variable in front of a command, she can try it for a single run:

```
CLAUDE_CODE_NO_FLICKER=1 claude
```

The mode was introduced as something to opt into, so in that release nothing changed on her screen until she set the variable to `1`.